Marta maintains a small in-house HTTP wrapper for her logistics team. She is adding a function that wipes out an agent's saved memories on the Claude API, and she has to decide which header arguments the function signature should accept.

The call she is wrapping is the beta Delete a Memory Store endpoint, `DELETE /v1/memory_stores/{memory_store_id}`. It lists three headers, each marked optional:

- `anthropic-version`, a string
- `anthropic-beta`, an array of `AnthropicBeta` values
- `anthropic-workspace-id`, a string

Her wrapper can therefore take two optional strings and one optional list. The example requests for this endpoint set `anthropic-version: 2026-10-21` and `anthropic-beta: agent-memory-2026-07-22`, and the Claude Platform on AWS example also sends `anthropic-workspace-id`. Her function's comment should carry a warning too: deleting a memory store removes all its memories and memory versions and can't be undone.